"Find the anomaly" is the opening instruction of Claude Academy's metrics narrative prompt for Claude Cowork, as in "Find the anomaly in this week's activation funnel." Beginning this way lets Claude scan the entire funnel for the step that actually moved. It keeps the analysis from anchoring on whichever metric the user happened to notice first.